**Stopping Claude Code when its sandbox cannot start**

A user who has enabled the sandbox in Claude Code may prefer a hard failure over a session that continues without sandboxing. Since the March 25, 2026 release, version 2.1.83, there has been a setting for that choice: it was added to end the program with an error whenever an enabled sandbox fails to start, instead of running unsandboxed. Its name is `sandbox.failIfUnavailable`.